**I've been pasting my own reference lists into the `ip-legal` plugin. What actually changes in the skills once I connect the integrations?**

That depends on the kind of tool. In the `ip-legal` plugin from Anthropic's claude-for-legal repository, connecting patent research lets the freedom-to-operate (FTO) and prior-art skills pull references automatically, so they no longer rely on lists you supply. A case-law tool affects the clearance and infringement-triage skills, which can then verify precedent and check whether a cited case is still good law. With Google Drive or Slack connected, portfolio exports, cease-and-desist (C&D) templates and enforcement-log updates route through the channel you designated.